Tom manages a property rental business and has a Claude project for tenant letters. He begins every chat by pasting the same paragraph from a sticky-note app: be polite, keep it short, sign off with the office name. On days when he forgets, the letters come out in a different voice.

Project instructions replace that pasted paragraph. They tell Claude how to behave across all conversations in a project. To add them, Tom opens the project, clicks "Add" or "+" next to "Instructions" to bring up the instructions panel, types his rules, and clicks "Save instructions." From then on they apply to every chat in that project, with no pasting needed. They also work alongside any user preferences Tom has already set in Claude, so both are in play when he chats within the project.